A contracts manager once sorted a review spreadsheet by notice period and found entries written in so many different styles that the sort was meaningless. She wants the next grid to be comparable from top to bottom.

The `tabular-review` skill in the `corporate-legal` plugin of Anthropic's `anthropics/claude-for-legal` repository handles this by giving every column a type that constrains the format of its answers. The aim is for a column to mean the same thing in row 1 as in row 200, and the skill sums up its reasoning as "Free text drifts. Types hold." Seven types are available: `verbatim`, `classify`, `date`, `duration`, `currency`, `number` and `free`. Her notice-period column would be typed `duration`, which returns a number plus a unit in every row.